**Milestone tracker and action item list compared**

Two tables carry the detail in the deal-tracker skill, which belongs to the investment-banking plugin in Anthropic's anthropics/financial-services repository. They differ in scope, columns and status vocabulary.

| | Milestone tracker | Action item list |
|---|---|---|
| Scope | One per deal | One running list across all deals |
| Rows | 18 listed milestones | One per action |
| Columns | Milestone, Target Date, Actual Date, Status, Notes | Action, Deal, Owner, Due Date, Priority, Status |
| Status values | On Track / At Risk / Delayed / Complete | Open/Done/Blocked |
| Priority | No priority column | P0/P1/P2 |
| Place in the Excel output | Per-deal tabs | Master list |

The milestone rows are set out in advance. They run from engagement letter signed, CIM (Confidential Information Memorandum) / teaser drafted, buyer list approved and teaser distributed, through NDA (non-disclosure agreement) execution, CIM distributed, IOI (indication of interest) deadline, IOIs received / reviewed and shortlist selected. The second nine are management meetings, data room opened, final bid deadline, bids received / reviewed, exclusivity granted, confirmatory diligence, purchase agreement signed, regulatory approval and close.

The action list has no preset actions. Only this table has an Owner column, and the skill insists on filling it in: "Action items without owners and due dates don't get done — be specific".

Both tables go into one Excel workbook, which also holds a weekly review summary and a pipeline overview with one row per deal. A Markdown summary for email or Slack can be added but is optional.